**How does a Kubernetes deployment of self-hosted Claude Managed Agents learn to trust the internal CA that signed our SMTP certificate?**

It uses the ConfigMap named in `server.trustedCA.configMapName`. When that value is not set, create a ConfigMap from your certificate file and set the value to `cma-trusted-ca`:

```bash
kubectl -n cma-server create configmap cma-trusted-ca --from-file=ca.pem
```

When the value is already set, leave it as it is and add your certificate to that ConfigMap's `ca.pem`. Other connections can rely on that file, which is the reason to add to it. Both routes end with a restart of the server, and a restart fails any check that is running.